**Continuity for a conversation that uses the `fallbacks` field**

Getting one refused request answered is only part of the work in a multi-turn chat, because later messages should reach the same Claude model that gave the reply. For applications that put `fallbacks` on a request and let Claude Platform retry on the server side, this continuity is built in. Say Claude Fable 5.2 refuses and `claude-fable-5-1` answers: the turns that follow are kept on `claude-fable-5-1`. The mechanism in server-side fallback that does this is named sticky routing.